Lead Maintainer is the ultimate project authority on the Model Context Protocol (MCP) contributor ladder in SEP-2148 (created 2026-01-15). The role holds all Core Maintainer privileges, which are final decision authority and governance participation, and adds veto authority and the power to appoint Core Maintainers. It is reserved for project founders and passes by succession only, so no minimum contribution period leads to it.